An instructor at a coding bootcamp wants Claude to work only from the course files during exercises, with no pulling in of pages from the web. The school's administrator emptied the list of permitted sites and assumed the job was done, but students also use Code sessions.

To block every web fetch in Claude Desktop on third-party (3P), Code sessions included, two settings go together. Set the egress allowlist `allowedEgressHosts` to `[]`, and add `"WebFetch"` to `disabledBuiltinTools`. The empty list makes the Claude tab refuse fetches, but the list doesn't limit Web Fetch, the built-in tool that retrieves a URL, in Code sessions. Disabling the tool covers them.

If the school routes Web Fetch through its own MCP server, that server makes the requests and the allowlist doesn't limit them, so the administrator must also stop that server's fetches.